**Q: So I can just type plain English to Claude to use the Railway plugin? I'm hoping I've got that right, because I'm not good at remembering commands.**

You have it right. The usage instruction in the Railway plugin's marketplace listing is to ask Claude to manage your Railway infrastructure using natural language. The listing offers example prompts for Claude Code, among them:

- "Deploy my app to Railway"
- "Create a new Postgres database for my project"
- "Check why my deployment is failing"
- "Show CPU and memory metrics for my service"
- "Create an S3 bucket in the Amsterdam region"

Each of these is an ordinary sentence stating the goal, and they span deployment, database creation, troubleshooting, monitoring and storage.